For a restore from backup, `CMA_STORE__CREDENTIALS_ENCRYPTION_KEYS_RETIRING` holds the encryption key that your self-hosted Claude Managed Agents server had when you took the backup. Pair it with your newest key in `CMA_STORE__CREDENTIALS_ENCRYPTION_KEY` when the log says `sealed under a different encryption key`, then start the old server again. On Kubernetes, both go in the `cma-server-keys` Secret. On Docker Compose, both go in the old `.env`:

```bash
CMA_STORE__CREDENTIALS_ENCRYPTION_KEY=<newest-key>
CMA_STORE__CREDENTIALS_ENCRYPTION_KEYS_RETIRING=<key-at-backup-time>
```